To limit Claude in Slack to people who have connected a Claude account in your organization, change Claude Tag's `Who can tag Claude` setting. Enterprise adds a second condition, a role granting Claude Tag access. One gap remains on Team plans: another company's people can sometimes still use Claude Tag in a Slack Connect channel, unless `How should Claude work in channels with guests` is set to `Restrict`, which ends its replies in that channel. The option to choose is `Only roles with Claude Tag access` on Enterprise and `Only members of your organization` on Team.